Every Friday, the IT lead at an architecture firm updates a spreadsheet of the tool connections that colleagues have added to the firm's Claude organization. She builds it from chat messages and memory, and it is always a few entries short.

The activity feed of Claude's Compliance API holds that history already. When an MCP server is added to the organization, the feed records an `mcp_server_created` activity (the `McpServerCreated` object). She filters for it:

```
GET /v1/compliance/activities?activity_types[]=mcp_server_created
```

Each result carries `mcp_server_id`, the server's tagged ID, and `mcp_server_name`, its display name, along with an `actor` and an optional `created_at`. Those fields fill her columns directly. A page can hold fewer than `limit` activities while `has_more` is `true`, so her script keeps paging until `has_more` is `false`.